While checking call volumes, platform engineer Adaeze finds rows with a count but no product name, and she wonders whether to add them to her total of HTTP calls. She is reading the legacy Claude Enterprise endpoint `GET /v1/organizations/analytics/usage_report` with an API key that has the `read:analytics` scope, grouped with `group_by[]=product`.

The `requests` field is a number or null, and it normally counts the API requests in a row's scope. Sandbox and code-execution events are the exception: for them, `requests` counts execution spans rather than HTTP requests, and those rows appear with `product: null`. Adaeze should not treat counts on such rows as HTTP calls, and her code needs to handle a null `requests` value. Teams starting a new integration should use `GET /v1/organizations/analytics/usage` instead.